**File events on a self-hosted server**

File events such as `session.files_synced` are in preview on self-hosted Claude Managed Agents and are subject to change. They require `self-hosted-files-2026-12-09` in the `anthropic-beta` header. The server sends `session.files_synced` once it finishes copying a turn's outputs, meaning the files that the agent wrote. A turn that changed no outputs produces no such event, so any wait for it needs a time limit, such as 5 minutes.